A config file lists Slack channel `C05HJKL6MNP` with Claude off and no instructions. A job finds that channel by Slack's IDs (setting it up if missing), compares its stored values, then sends what differs and clears what isn't declared, as in this Python call:

```python
client = anthropic.Anthropic()

channel = client.beta.organization.claude_tag.slack_channels.update(
    "slch_011CZkZmRt4vNq8sHbYw2KdX",
    settings={"enabled": False, "instructions": None},
)
```

That is a version-control sync with the Enterprise-only, beta Claude Tag API. Reply mode and an environment that's a restricted runner pool need separate handling. Review changes first, since syncing may end running sessions or make Claude answer somewhere new.